# Cameras, Microphones and Speakers Compared in the Zoom Video SDK for Web

The `Stream` object of the Zoom Video SDK for Web, as documented in the API reference of the partner-built Zoom plugin (anthropics/knowledge-work-plugins), treats the three kinds of device in parallel ways. Each kind has a method to list devices, a method to read the active device's ID, and a method to switch.

| Task | Camera | Microphone | Speaker | Returns |
|---|---|---|---|---|
| List devices | `getCameraList()` | `getMicList()` | `getSpeakerList()` | `MediaDevice[]` |
| Read active ID | `getActiveCamera()` | `getActiveMicrophone()` | `getActiveSpeaker()` | `string` |
| Switch | `switchCamera(cameraId)` | `switchMicrophone(micId)` | `switchSpeaker(speakerId)` | `ExecutedResult` |

Microphone naming is uneven. The list method uses the short form `getMicList()`, while the other two microphone methods spell out "Microphone".

Starting and stopping also run in parallel. On the video side, `startVideo(options?)` starts the camera and `stopVideo()` stops it. On the audio side, the matching pair is `startAudio(options?)` and `stopAudio()`. All four return `ExecutedResult`, and both start methods accept an optional options argument.

Audio has a group of mute methods. `muteAudio(userId?)` and `unmuteAudio(userId?)` take an optional user ID, and `isAudioMuted(userId?)` reports the mute state as a boolean. Two more, `muteAllAudio()` and `unmuteAllAudio()`, mute or unmute everyone and are host methods.

```typescript
const cameras = stream.getCameraList();
const mics = stream.getMicList();
const speakers = stream.getSpeakerList();
const currentMic = stream.getActiveMicrophone();

if (stream.isAudioMuted()) {
  stream.unmuteAudio();
}
```